A data scientist is trying to match the many names that companies give their statement lines to one standard set of codes, and general-purpose models keep getting it wrong. The startup Kepler approached such tasks by training its own specialized models for recall. Some of them use Claude as the foundation, and some are proprietary to Kepler. According to Anthropic's April 30, 2026 article on the company, these models scored 94% accuracy on tasks like mapping financial statement labels to standardized taxonomy codes, compared with the 38-46% accuracy achieved by other models. The specialized models sit alongside the Claude models in Kepler's multi-stage pipeline, where Opus 4.7 handled complex reasoning and Sonnet 4.6 handled more constrained, higher-throughput stages.